**We're moving our Claude Enterprise MCP tunnel from Helm to Argo CD. Do I have to rewrite the post-deploy verification?**

You can keep it. Helm, Argo CD and `kubectl apply` deployments all verify a change with the same pair of commands, in this order:

```bash
kubectl -n mcp-tunnel rollout status deployment/mcp-tunnel
kubectl -n mcp-tunnel get pods -l app.kubernetes.io/component=gateway
```

Two conditions mark the change as complete: none of the old pods is left, and every new pod is Ready. For the tunnel, Ready means that the pod is connected to Anthropic. If new pods don't reach Ready, correct what stalled the rollout immediately. An install with another install name uses that name in place of `mcp-tunnel` in both commands.